**`upstream.allowed_ips` in the MCP tunnel proxy config**

`upstream.allowed_ips` is a list of IP ranges in `config/mcp-proxy.yaml`, the proxy config of a Claude Enterprise MCP tunnel deployed with Docker Compose. It protects against server-side request forgery. Set it to the narrowest ranges that still cover the servers that you route to. The reference deployment uses this value:

```yaml
upstream:
  allowed_ips:
    - 10.0.0.0/8
```

Replace that range with ones that fit your own routed servers as closely as possible.